**How Tenant Restrictions work**

Tenant Restrictions, the network-level access control for Claude on Enterprise plans and Console organizations, split the work between two parties. The organization's network proxy injects an HTTP header into requests going to Claude, and that header carries the list of allowed organizations. Anthropic then validates the header and blocks access from any organization that is not in the allowed list.